**Q: Claude for Government seems to have two kinds of group settings. What's the difference, and who runs each?**

They differ in scope, position in the Config chain and owner. Both set values for a directory group, a group your identity provider has pushed over SCIM.

**Tenant-wide group settings** sit between the tenant and the organization in the chain of levels that resolves each setting. Tenant administrators manage them.

**Organization group settings** are scoped to one organization and come after the organization in the chain. They apply only to people who are members of both the group and that organization, so a group member in another organization doesn't receive them. Organization owners manage these for their own organization.